One flaky database call inside a helper agent wiped out a whole analysis job at Grace's analytics shop, including the work of three healthy helpers.

Failure handling in the Claude Cookbook notebook "Multi-agent teams under latency pressure and budgets" (Python, Messages API, default `claude-fable-5-1`) separates helpers from the lead:

```python
except Exception as e:
    hub.status[name] = "crashed"
    final = f"[{name} crashed: {e!r}]"
    log(hub, clock, name, final)
    if report_to is None:
        raise
```

A helper has `report_to="lead"`, so it is marked "crashed" and the crash message goes to the lead as its final report while the team carries on. The lead has no `report_to`, so its exception is re-raised to Grace's calling code. Endless loops are bounded too: `run_agent` defaults to `max_turns=40`, helpers are started with `max_turns=15`, and an agent that reaches its limit returns a message such as `[lead stopped after max_turns=40]`.